Attached files in a Claude chat are not part of the shared snapshot when that chat is shared; the file itself remains private. One exception applies on Team and Enterprise plans. There, members of the user's organization may be able to open the chat's files and continue the chat on their own, and anyone who continues it keeps a copy of its files.